# Decision guide: separating end-customer ZDR traffic by Claude platform

If you offer zero data retention (ZDR) to your customers (end customers) under the Platform Zero Data Retention terms, requests from eligible and ineligible end customers must travel separately for the covered models. The platform determines the setup.

| Platform | Unit of separation | How you learn that access is on |
| --- | --- | --- |
| Claude API | Workspace | Confirm retention settings and send a test request |
| Claude Platform on AWS | Workspace | Confirm retention settings and send a test request |
| Claude Models on Google Cloud (Anthropic managed) | Workspace | Confirm retention settings and send a test request |
| Claude Models on Google Cloud (Google managed) | Google Cloud project | Account team confirms |
| Amazon Bedrock | AWS account | Account team confirms |
| Microsoft Foundry | Azure subscription | Account team confirms |

Finish the access check before moving eligible traffic.

**On a workspace platform,** an organization admin creates a workspace for each group and enables 30-day retention on the one for ineligible end customers. Skip the Default Workspace for both groups. On the Claude API, any user whose organization role allows API access can use it.

Workspace selection differs too. Claude API workloads hold a credential per workspace, such as a service account's federated token. Requests on Claude Platform on AWS and on Google Cloud (Anthropic managed) name their workspace.

**On Google Cloud (Google managed),** ZDR can reach every project linked to your company, even one that you or Anthropic link after acceptance, and might reach models beyond your terms. The project's retention setting might not block it. You can't undo it, and your account team might not manage to either. Put requests that shouldn't get ZDR in a new project that meets its models' 30-day retention requirement, ask the account team to keep ZDR off it, and link it in the Verification Portal only after they confirm.